Why would an admin on Claude Platform pick a fresh workspace before connecting an Azure key? Existing data remains under Anthropic's key, so a new workspace is preferred, and whichever workspace is used must retain data. That requirement sits alongside three organization-wide ones: Anthropic's approval for Access Transparency, an enabled Compliance API, and the encryption feature itself being switched on for the organization. Together they are prerequisites for customer-managed encryption keys (CMEK) with Azure Key Vault.